Revalidata Contracts, the contract deadline reader in the Claude plugin marketplace, is priced per contract. Its listing states that the first 3 contracts are free and that each one after those costs $0.50. At that rate, a user who has five contracts read pays nothing for the first three and $1.00 in total for the remaining two.